**`notifications/tasks` in MCP Tasks**

`notifications/tasks` is the notification that a Model Context Protocol server can use to push status updates about a task, the durable handle the Tasks extension returns for a long-running request. Clients opt into these updates through the `subscriptions/listen` mechanism. Every notification carries the full task state, so the client does not need an extra `tasks/get` round-trip (the request normally used to poll a task) after receiving one.